**Configuration review: Entra ID sign-in to Vertex for Windows and Linux machines**

The change under review configures Claude Desktop on 3P for a fleet of Windows and Linux computers. It sets `inferenceVertexWorkforceAuthFlow` (enum, since 1.25927.0) to `broker` for everyone and gives `inferenceVertexWorkforceOidc`, the object describing the OpenID Connect identity provider, these attributes:

```json
{
  "clientId": "YOUR_DESKTOP_APP_CLIENT_ID",
  "issuer": "https://login.microsoftonline.com/{tenant-id}/v2.0",
  "scopes": "openid profile email offline_access",
  "omitOfflineAccess": true
}
```

**Blocking: Linux.** The Microsoft Entra broker flow does not work on Linux. It relies on Web Account Manager on Windows or Company Portal on macOS. Give the Linux machines `browser`, the default, which signs in through the system browser, and register `http://127.0.0.1/callback` in Entra. Other providers take the form `http://127.0.0.1:<port>/callback`.

**Approved with a follow-up: Windows.** `broker` needs Microsoft Entra ID and an issuer of the form shown, so that line is right once the tenant ID is filled in. Confirm that the broker's redirect URIs were added to the Entra ID application registration. This flow can satisfy Conditional Access device and token-protection policies.

**Please justify: `omitOfflineAccess`.** It should be on only if the provider rejects `offline_access` on this client. With it enabled, users must sign in again whenever the token expires. Remove it unless that rejection has been seen.

**Nit: `scopes`.** The space-separated value repeats the default exactly and can be deleted.

**For rollout.** Should the app refuse a sign-in callback over its referrer, the app log will name the rejected host. Add it to `additionalRedirectReferrerHosts`, a space-separated list of hostnames accepted alongside the authorization URL's host.